A recipe app runs on Claude Haiku 4.5. The developer wants Claude to look up 30 ingredient prices in one script, so he adds the code execution tool at version `code_execution_20260120`. The tool version is accepted, and he assumes scripted lookups are now possible.

They are not. What he wants is programmatic tool calling, where Claude calls his tools from code in a code execution container. Claude Haiku 4.5 accepts `code_execution_20260120` and later tool versions but doesn't support programmatic tool calling.

To stay with a Haiku model, he switches to Claude Haiku 5.5, the only one listed as supporting the feature. It is available through the Messages API on all four platforms: the Claude API, Claude Platform on AWS, Claude Models on Google Cloud (Anthropic managed), and Microsoft Foundry (hosted on Anthropic).